**Q: File format and formatting rules for proposals from the Small Business plugin's proposal-builder skill?**

Anthropic's skill tells Claude to deliver every proposal as both DOCX and PDF, every time, because the customer wants the PDF and the owner sometimes needs to edit. Its other formatting rules are these:

- The owner's logo and colors are used when available from the template or brand assets.
- Numbers in the price table are right-aligned, and currency is formatted as currency.
- Page numbers and the proposal number go in the footer, so that pages don't get separated.
- The signature block goes on its own page if the document runs past two pages.